**Create User Profile**

Create User Profile is an endpoint of Anthropic's beta User Profiles API, which lets a platform register the end customers that it serves.

```
POST /v1/user_profiles
```

One call registers one of the platform's end customers. In return the platform gets an ID, which it sends on the requests that it makes for that customer, so that each of those requests names who it is for.